As advisors, Claude Opus 4.8 (`claude-opus-4-8`) and Claude Opus 4.7 (`claude-opus-4-7`) each serve seven executors in the Claude API's beta advisor tool, where the executor runs the task and the advisor gives it strategic guidance. The seven are Claude Opus 4.8, Opus 4.7, Opus 4.6, Sonnet 5, Sonnet 4.6, Haiku 5.5 and Haiku 4.5. Both models are unsupported as advisors for Claude Sonnet 5.5, Sonnet 5.6, Opus 5, Opus 5.5 and Opus 5.6, and for every listed Claude Fable or Claude Mythos executor.